**Turning a local image file into a base64 string for Claude in Python**

To send a picture from disk to Claude as base64, a Python program takes four steps. It opens the file with mode `"rb"` (binary), reads the contents, passes them to `base64.b64encode`, and calls `.decode("utf-8")` to convert the encoded data to a string.

```python
import base64

with open("../images/best_practices/nine_dogs.jpg", "rb") as image_file:
    binary_data = image_file.read()
base64_string = base64.b64encode(binary_data).decode("utf-8")
```

The Claude Cookbook's vision best-practices notebook, published May 8, 2024, packages the same steps as a reusable function that takes an `image_path` argument and is named `get_base64_encoded_image`.